Every twenty minutes or so, a craft marketplace runs a burst of product-description jobs, each carrying the same lengthy category guide. The bursts press against the account's usage ceiling, and the developer has added sleeps between calls to stay under it.

Prompt caching offers another lever. When a Claude API request reuses a stored prompt prefix, that is a cache hit, and cache hits are not deducted against the rate limit. The gap between bursts outlasts the default 5-minute cache lifetime, so the guide has to be written again each time. Marking the guide's block for the 1-hour cache lets the entry last across the gap, which improves rate limit utilization:

```json
"cache_control": {"type": "ephemeral", "ttl": "1h"}
```

The 1-hour duration comes at additional cost and is available on every platform that supports prompt caching.